The Cottages plugin, listed in the Claude marketplace for discovering UK holiday cottages, provides two tools. One is named `search-cottages` and the other is named `send_feedback`. The two identifiers are punctuated differently: the first joins its words with a hyphen, while the second joins them with an underscore.